**Connected apps in Claude artifacts**

An artifact is something Claude makes that opens beside the conversation, such as a dashboard, a document, or a small interactive tool. On Pro, Max, Ultra, Team, and Enterprise plans, on Claude on web and desktop, an artifact can also reach into the apps a person has connected to Claude. It can read from and write to tools like Asana, Google Calendar, and Slack, and it can use any custom connectors the person has set up. The Free plan doesn't include this.

Access starts with an approval. When an artifact first needs a connected app, Claude lists the apps and tools it will use and asks for permission. Individual tools can be switched off at that point, and the choice is remembered for later uses of the same artifact. An organization's policy can make the prompt recur: a tool set to "Needs approval" triggers a request each time an artifact uses it, unless "Always allow" is offered and the person selects it.

Connections belong to the person using the artifact. If Dana builds a meeting planner on top of Google Calendar and shares or publishes it, Luis connects his own Google Calendar when he uses it. One exception exists. With live sharing, the artifact shows results from the connection of the editor who shared it.

Team and Enterprise plans add an administrative control. An owner has an off switch, applying to the whole organization, that relates to artifacts' use of connected apps. The Artifacts admin guide for Team and Enterprise plans covers it.